One API key was pasted into three internal tools at a brewery years ago: a label copywriter, a supplier-email drafter and a tasting-note summarizer. Now the owner wants only the email drafter made cheaper, with proof of the savings.

Proof isn't available yet. Usage and Cost Analytics API reports cover the whole organization, and a key shared across projects blends their Claude traffic. Neither the drafter's current spend nor the confirmation read after switching to the cheaper version can be attributed to it.

The prerequisite is separation: each project gets its own API key or workspace. Reads of `/v1/organizations/analytics/usage` and `/v1/organizations/analytics/cost` can then be narrowed with `api_key_ids[]` or `workspace_ids[]`. A Claude Enterprise organization can't split by key or workspace. How much optimization the drafter deserves follows its own spend, not the brewery's blended total.